# Partial Views: Connector Limits in Year-End 1099 Preparation

A year-end 1099 list names the contractors that a business paid, their totals and whether a tax ID is on file. The tax-season-organizer skill in Anthropic's Small Business plugin recognizes that some connected systems see only part of that picture, or none of it, and it tells Claude how to treat each one.

Square shows none of it. No payments to external parties come through its connector, its payouts go to the business's own bank, and Square Payroll, where contractor pay lives, is out of the connector's reach. The skill has Claude state by name in the Sources section that Square contributed nothing to the 1099-NEC list.

Zoho Books shows part of it. Vendors come from `list_contacts` with `contact_type=vendor`. The `track_1099` field is Zoho's own flag for 1099 eligibility, and `tax_id_type` or the presence of a tax ID signals whether a W-9 is on file. Totals come from `list_expenses` per `vendor_id`, summed on `total` by payment year. Only expenses count, because there is neither a bill object nor a vendor-payment list. A vendor paid through bills therefore never appears. Claude is told to disclose this and, when the business uses bills, to ask for the Payments Made or Vendor Balances export from Reports.

Ramp plays a supporting part. Its vendor and bill records help confirm a payee list built from the ledger, as a cross-check and not as the source of truth. In quarterly mode the ledger is again the reference point: Ramp's card spend by category informs the expense side, and anything not yet synced is named as an adjustment because the profit and loss report omits it. Ramp is able to approve bills and mark them ready to sync, but the skill only reads. Its connector query guide says: "Nothing in this skill writes."